A wedding seating planner sets a small reasoning allowance for parties under fifty guests and a larger one for banquets. After the developer changed the model to `claude-sonnet-5`, every request failed with a 400 error, whatever the allowance.

The allowance was sent as manual extended thinking, where `N` is the number of tokens:

```
thinking: {type: "enabled", budget_tokens: N}
```

That form had been deprecated on Claude Sonnet 4.6. On Claude Sonnet 5, launched June 30, 2026, it was removed, and sending it returned a 400 error. Changing the value of `N` does not get around the rejection.

Claude Sonnet 5 had adaptive thinking on by default, so the planner does not have to switch thinking on. The fix is to delete the manual `thinking` block, along with the guest-count logic that computed `budget_tokens`, from requests to Claude Sonnet 5.